**Consistency across Claude SDK languages**

An accumulated stream gives back the same `Message` type as a non-streaming call, and that helper shape is one of the things kept alike across Anthropic's Claude SDKs. The meaning of headers and the strings that the model can see are kept alike as well. Client-side policies, for instance the `max_tokens`/timeout guard on non-streaming requests, are included where a given SDK has them. The contributor file CLAUDE.md in anthropic-sdk-rust defines this scope.